Developers using tools on the Claude API sometimes want to tell Claude what to do with a tool's output. Writing those directions into the output itself can lead Claude to flag it as prompt injection, refusing to act or asking the user for confirmation. The remedy is to separate the two: data alone stays in the tool's result, and the directions can go in a `user` turn placed after the `tool_result` block.